**Q: Claude for Legal: how do I compare a rule change to our policies, and where do I see what's still unresolved?**

Two agents in the `regulatory-legal` plugin of Anthropic's Claude for Legal handle this. Policy Diff takes a specific regulatory change and diffs it, meaning compares it, against the indexed policy library. Gap Tracker is the tracker of open gaps, showing what has been flagged and not yet closed.

```
/regulatory-legal:policy-diff
/regulatory-legal:gaps
```

The first command runs Policy Diff and the second runs Gap Tracker. What either one produces is a draft for attorney review, and the attorney using the plugin is responsible for the legal positions taken in the work product.